An application that retries declined Claude API requests in its own code needs its own message ready, because the list of models can run out. When each model in turn declines, for example `claude-haiku-5-5` and after it `claude-sonnet-5-5`, there is no further model to try. The app recognizes the case by the response it holds after the loop: `stop_reason` is still `refusal`, so the last refusal stands.